**Design note: inventory record for MCP tunnel release 3.0.0 in Claude Enterprise**

Our platform team keeps a record of each deployed component so that any engineer can compare a running system with a published release. This entry covers release 3.0.0 of the MCP tunnel stack for Claude Enterprise, dated December 15, 2026. No Helm chart 3 release was published before it, and the reference Docker Compose file also made its first published appearance here.

| Component | Name and version | Digest |
| --- | --- | --- |
| Helm chart | `tunnel` `3.0.0` | `sha256:0a37c8cdadc366611c92db24d0c13bb616484d036acf7454b1d275fe9d92aa17` |
| Proxy image | `tunnel-gateway` `v1.0.0` | `sha256:c146ff0fe686494319ef97252d598165e0ae04f75ab0be15b1639bb4db176593` |
| Tunnel client image | `tunnel-client` `v0.4.9` | `sha256:c2c8d7e0b49f5cd892d76e9912d87a7c543d929425637d7d2fa7a57d1444f94b` |

We record digests next to versions because a Docker Compose deployment is matched to its release through the image digests.

**Setup component.** The record has no row for setup. That component runs from the proxy image, so `tunnel-gateway` serves as both the proxy and the setup image, and its single digest is the one to consult for either role.

**Certificate authority.** In release 3.0.0, a certificate authority (CA) that the setup component creates uses ECDSA P-384. We note the algorithm as a property of setup-created CAs only.

**Support status.** Chart 3.0.0 is the oldest version that Anthropic supports, and later charts are supported as well. The images of those releases are included, which covers the two image rows above. Anthropic announces an increase of the minimum in advance, and we will revisit this entry when such a notice arrives.